A tool that needs 45 minutes would outlast the 30-minute limit that Anthropic's Python async tool loop tutorial (Claude Messages API) applies once Claude has ended its turn, and the loop would end before the result arrived. The rule is to make that limit exceed the slowest tool's run time. The 30 minutes and the 600-second cap on one `wait` call (`MAX_WAIT_SECONDS`) are both picked by the application. For the 45-minute tool, raise `MAX_IDLE_SECONDS`:

```python
MAX_IDLE_SECONDS = 3600
```